**Self-hosted Managed Agents and ZDR: automatic?**

*A teammate told me that self-hosting Claude Managed Agents always makes it eligible for zero data retention. Is that the whole story?*

Your teammate dropped a condition. Claude Managed Agents, which is in beta, is not eligible for zero data retention (ZDR). The single exception has two parts: the Managed Agents setup is self-hosted, and it falls under Legacy ZDR. Self-hosting alone doesn't match the exception, and Legacy ZDR without self-hosting doesn't either. Outside that combination, treat Managed Agents as not eligible. Keep in mind that Managed Agents sessions are stateful resources whose transcripts persist until you delete them. These terms apply to the `/v1/agents`, `/v1/sessions` and `/v1/environments` endpoints.